The technical lead of a ticketing startup does organization housekeeping only now and then. She signed in under a profile called `admin` with the `ant` CLI to call Claude Platform's Admin API, finished, and ran `ant profile activate default`. She believes the admin sign-in is now gone from her machine.

Switching profiles changes only which one is active. The profile she signed in under keeps its credential on disk. If she won't need that credential for her next admin session, she logs that profile out by name:

```bash
ant auth logout --profile admin
```

This revokes the profile's tokens on the server and deletes the credential. The argument is the name used at sign-in, so a profile with a different name takes that name instead of `admin`. The broader `ant auth logout --all` removes every profile and credential, and is meant for the case where no other profile exists to switch to.